**Firefox and the Zoom Meeting SDK for Web**

Firefox lacks three features of the Zoom Meeting SDK for Web, according to the browser-support reference in the Zoom plugin for Claude (`partner-built/zoom-plugin` in `anthropics/knowledge-work-plugins`). There is no WebRTC video, since Firefox uses a different implementation. There is no tab audio sharing. There is also no Stay Awake feature, which in the browsers that have it relies on the WakeLock API.